**Our platform engineer has the organization developer role. Can I hand her MCP tunnel upkeep in the Claude Console?**

Not with that role. In the Claude Console, only members who hold the admin organization role can manage MCP tunnels. An organization developer gets a read-only view: she can see the tunnels, but she can't change them. The organization role is the one that matters for this, meaning the role a person holds across the whole organization. If tunnel changes in the Console are going to be her job, she needs the admin organization role. Otherwise an existing organization admin makes the changes, and she uses her view access to check them.